**An Allow desktop extensions switch that looks off in Claude Desktop on 3P**

An **Allow desktop extensions** switch in the off position doesn't prove that a value was saved, because the Enterprise Admin Console and the in-app configuration window of Claude Desktop on third-party (3P) show it that way for an unset key too. Flipping the switch on and back off, then saving, writes `false` explicitly. The key behind the switch is `isDesktopExtensionEnabled`, whose default of `false` keeps installed desktop extensions, which are `.mcpb` files, from loading.